Better compatibility with terminals was the goal of a display option that Claude Code gained on April 2, 2025. The option was a color theme, meaning a set of colors for the Claude Code interface, and it shipped as part of version 0.2.30. This addition was the ANSI color theme.